From Java 1.8 at the low end to Java 24 at the high end: that is the version range covered by the Claude marketplace plugin that connects Claude Code to the Eclipse JDT Language Server. A project may be configured with Maven, with Gradle, or as a standalone Java project. The plugin offering this coverage is Java LSP (Eclipse JDT.LS).